Two identifiers and two types appear in each Claude Managed Agents (beta) webhook body, at different levels. The outer `id`, such as `whe_9d5c1f7e...`, belongs to the event, and the outer `type` is `event`. The resource's identifier, such as `sesn_01XYZ...`, and the specific event name, such as `session.status_idled`, are nested with `organization_id` and `workspace_id` under `data`. A top-level `created_at` completes the structure, which is identical for every event.

```json
{
  "type": "event",
  "id": "whe_9d5c1f7e...",
  "created_at": "2026-03-18T14:05:22Z",
  "data": {
    "type": "session.status_idled",
    "id": "sesn_01XYZ...",
    "organization_id": "8a3d2f1e-...",
    "workspace_id": "c7b0e4d9-..."
  }
}
```